**Interpreting errors when looking up one local session**

A session lookup that ends in 404 Not Found does not prove the session never existed. In the Compliance API for Claude Enterprise, the same response appears when all of the session's calls have expired, when zero data retention applies, or when the session lies beyond the key's readable organizations, as sessions under a different parent organization do. A badly formed ID yields 400 Bad Request instead. Success delivers an unwrapped session object, matching a list entry and holding no transcript. The endpoint, for sessions on users' machines, is `GET /v1/compliance/apps/sessions/local/{session_id}`.